**Q: Should my coding agent have web access, and how do I switch it off in Rust?**

My Managed Agents agent doesn't need anything from the web for its job. Any reason to leave web search and fetch enabled just in case?

**A:** Leave them off. The agent toolset's two web tools, web fetch and web search, should be enabled only when the job needs the web. In the Anthropic Rust SDK (beta Managed Agents types), each has its own config, added to the toolset with `.add_config(...)`:

```rust
use anthropic::types::beta::agents::{
    BetaManagedAgentsAgentToolset20260401Params,
    BetaManagedAgentsWebFetchToolConfigParams,
    BetaManagedAgentsWebSearchToolConfigParams,
};

let toolset = BetaManagedAgentsAgentToolset20260401Params::new()
    .add_config(BetaManagedAgentsWebFetchToolConfigParams::new().enabled(false))
    .add_config(BetaManagedAgentsWebSearchToolConfigParams::new().enabled(false));
```

The first `.add_config(...)` disables web fetch and the second disables web search. Pass the toolset to `.add_tool(toolset)` on `AgentCreateParams` when creating the agent.